A new tool name came with the Claude 4 release of Claude's text editor tool, chosen to reflect an architecture built on `str_replace`, the command that swaps an exact piece of text in a file for new text. That release kept all earlier capabilities with a single exception, the `undo_edit` command, which it dropped. It shipped on April 29, 2025 under the version identifier `text_editor_20250429`.